Migration review for Claude Fable 5.2 means rereading the prompts and harnesses that were built for earlier models before moving them to the new one. A harness is the code around the model that assembles requests and runs tools. Anthropic recommends this review because its testing found three kinds of trouble with older instructions and interventions on Claude Fable 5.2: some made tasks more expensive, some produced side effects, and some had simply stopped doing anything.